# Worked example: tagging work by client in Claude Desktop on 3P

An agency running Claude Desktop on 3P (a third-party deployment) wants to see which client each project serves, in its OpenTelemetry collector and at its model provider. The beta `usageTags` key, available since 18.57950.0, covers this. It is an array of tag definitions; here is one value for it, written as JSON:

```json
[
  {
    "name": "client",
    "values": ["northwind", "contoso"],
    "required": true,
    "chatsAndSessions": "optional",
    "header": "X-Client"
  }
]
```

`name` is the only mandatory attribute. It may contain up to 64 letters, digits, dots, hyphens and underscores. The tag `client` is sent as `claude.project.client`, and that name is used for chats and sessions as well as projects.

Because `values` is set, users choose between two entries; omitting it would let them type any text. With `required` on, nobody can create a project without filling in the tag. `chatsAndSessions` governs tagging a chat or session outside a project. It defaults to `off`; this agency chose `optional`, and `required` is the third choice.

Setting `header` makes every tagged model request carry the tag's value in `X-Client`. An untagged request keeps whatever value `inferenceCustomHeaders` assigns to that header. Code sessions started by a launcher never send the tag in the header.

For a label the administrator fixes, the agency uses `otlpResourceAttributes` (since 1.5354.0), a name → value object attached to every span, metric and log. Two names need care there: an `enduser.id` entry takes priority over the signed-in user's identity, and a `service.name` entry affects Code sessions only.